**Q:** After optimizing, how do I prove the thing got faster rather than trusting my gut?

**A:** Measure it with a benchmark, which is a test that records performance so that you can compare code before and after a change. Anthropic's article "Optimize code performance quickly" (October 6, 2025) says that tools like Claude Code, its agentic terminal coding tool, can generate benchmark tests to measure improvements objectively. That helps you validate whether an optimization actually delivers the gain you expected. The article shows this example prompt for Claude Code:

```
> Optimize this payment processing function and benchmark results
```